**Decision guide: is this event an unanticipated problem?**

Section 8.4.1 of the clinical protocol template in Anthropic's clinical-trial-protocol skill offers example text, to be customized as needed, based on the view of the Office for Human Research Protections (OHRP). The questions below apply it to an incident, experience or outcome in a trial.

**First, does the reporting requirement cover the study?** The template says reporting of unanticipated problems (UPs) applies to non-exempt human subjects research conducted or supported by the Department of Health and Human Services (HHS).

**Next, test three criteria.** OHRP generally considers an event an unanticipated problem involving risks to participants or others when it meets all three.

1. *Is it unexpected?* Judge its nature, severity or frequency against two references. One is the set of research procedures described in protocol-related documents, such as the protocol approved by the Institutional Review Board (IRB) and the informed consent document. The other is the characteristics of the participant population being studied.
2. *Is it related or possibly related to participation in the research?* "Possibly related" means there is a reasonable possibility that the procedures involved in the research may have caused it.
3. *Does it suggest greater risk?* The event must suggest that the research places participants or others at a greater risk of harm than was previously known or recognized. Harm includes physical, psychological, economic or social harm.

**If all three answers are yes,** the event fits the definition. It generally warrants consideration of changes to the protocol or consent so that the safety, welfare or rights of participants or others are protected. The template adds that other UPs may warrant corrective actions at a specific study site.